**Q: Hi! Beginner here. My company does most things on Google Cloud and a bit on AWS. Can I try those hosted agent sandboxes from either, or is it Anthropic's own API only?**

You have options on both. The feature is called cloud sandboxes, part of Claude Managed Agents, and besides the Claude API it is offered through Claude Platform on AWS and through Claude Models on Google Cloud (Anthropic managed). Look for those exact offering names, as they are the ones listed as supported. On all three platforms the feature is in beta and is listed for all models, and the required beta header is `managed-agents-2026-04-01`. To get going, you create an environment with `type: cloud`, which defines the sandbox configuration, then pass its ID when you start a session.